Mei works on tooling for an accounting team whose spreadsheets run far off the right edge of the screen. Her question is whether sideways movement can be expressed at all, and what the smallest valid request contains.

`BetaComputerScrollInput`, the input of the computer toolset's `scroll` action in the Claude beta Messages API, has two required fields. `scroll_amount` is a number giving how many "clicks" of the scroll wheel to apply. `scroll_direction` is a `BetaComputerScrollDirection`, which takes one of four values: `"up"`, `"down"`, `"left"` or `"right"`. Sideways movement is therefore covered by the last two.

A minimal input for reaching later columns looks like this:

```json
{"scroll_direction": "right", "scroll_amount": 4}
```

Mei's validator rejects a scroll input that lacks either field or uses any direction outside those four strings.